An administrator who pins a Claude model version to an inference profile ARN in managed settings can have that mapping carry through to the enforced Default model in Claude Code, without user or project overrides redirecting it. In this situation Claude Code reads `modelOverrides` from managed settings alone when it resolves the Default. The condition that brings this behavior is having `enforceAvailableModels` set in managed settings.